**Model router: which targets must never receive `budget_tokens`?**

*One request template, many Claude models. Need the list so I can strip the field.*

Strip it for these, because the Claude API returns a 400 when `budget_tokens` (the fixed token allowance for thinking) is sent to them:

- Fable 5, 5.1 and 5.2
- Mythos 5, 5.1 and 5.2
- Opus 4.7 and later
- Sonnet 5 and later
- Claude Haiku 5.5

On the Fable, Mythos, Opus and Sonnet versions above, the parameter is removed. Claude Haiku 5.5 supports only adaptive thinking and rejects a budget as well. All of them use adaptive thinking in its place, so the template should carry:

```typescript
thinking: { type: "adaptive" },
```

Opus 4.6 and Sonnet 4.6 are a separate case, where `budget_tokens` is deprecated.